# The Sales Plugin for Claude: An Overview

Sales is a plugin listed in the Claude marketplace at claude.com/marketplace/plugins/sales. It covers five areas of a seller's job: prospecting, outreach, pipeline management, call preparation and deal strategy. The pipeline, in this context, is the set of deals that a seller or team is working on.

## What the plugin does

The marketplace listing describes a plugin that preps calls, summarizes and follows up, researches accounts, reviews deals and pipeline, and writes the forecast. Its material comes from the tools that a team already uses, namely its CRM (customer relationship management system), email, calendar and chat, or from uploaded files.

The plugin also acts. It updates records, drafts or sends email, posts to chat and books meetings, and it does these things when the user asks.

## Skills

Part of the plugin's work is done by skills, which activate automatically when they are relevant. Five are listed:

1. **Account research** gathers company intel and key contacts.
2. **Call prep** supplies suggested agendas and discovery questions.
3. **Daily briefings** come with pipeline alerts.
4. **Outreach drafting** is research-first.
5. **Competitive intelligence** includes differentiation matrices and sales talk tracks.

Two different triggers are therefore at work. Relevance is what activates a skill such as call prep, while a request from the user is the condition attached to updating a record, sending an email, posting to chat or booking a meeting.